**Sorting permission denials by cause**

Yusuf runs nightly data-cleanup agents on the Claude Agent SDK for TypeScript and sends an alert when an action is denied. His alert code searches the message text for keywords to guess the cause, and it breaks whenever the wording shifts.

Version 0.3.178 made permission-denied advisory messages carry typed denial reasons, `safetyCheck` and `asyncAgent`, so that SDK consumers can match denial causes programmatically. Yusuf replaces his keyword search with a comparison against those two values and routes each to a different alert.

His jobs also include workflow agents. Version 0.3.199 added a `blocked` field to `workflow_agent` progress events, indicating when an agent was blocked by the auto-mode safety classifier. He reads `blocked` to mark such agents on his status page. The typed reasons need 0.3.178 or later, and the `blocked` field needs 0.3.199 or later.